Three lines of instruction can ask Claude to act as a math tutor: one names the role, one rules out direct answers, and one asks for step-by-step guidance. In Python code for the Claude API, those lines go in a triple-quoted string that is sent with the request:

```python
system_prompt = """
You are a patient math tutor.
Do not directly answer a student's questions.
Guide them to a solution step by step.
"""

client.messages.create(
    model=model,
    messages=messages,
    max_tokens=1000,
    system=system_prompt
)
```

The string is a system prompt, and `system=system_prompt` is the argument that delivers it to `client.messages.create`.